**Q: I'm new to the Claude Agent SDK for TypeScript and want to fan work out to lots of subagents. Is there a ceiling on how many can be going at once, and can I move it?**

There is a ceiling, and you can change it. Version 0.3.217 of the TypeScript SDK added a cap on concurrently running subagents and set its default at 20. To use a different number, override the default with `CLAUDE_CODE_MAX_CONCURRENT_SUBAGENTS`. Keep this apart from the nesting limit, which the same release lowered from 5 to 1. Nesting concerns subagents that spawn their own subagents, and it has its own variable, `CLAUDE_CODE_MAX_SUBAGENT_SPAWN_DEPTH`.